To roll a plugin out to a dozen regional teams quickly, a developer at a grocery distributor fires all the access updates in parallel. Some return `503`, and those teams' settings are not applied. The Plugins API for Claude Enterprise organizations handles simultaneous installation-setting writes for the same plugin one after another, and it can answer some of them with `503` instead of applying them. Send a plugin's writes one at a time, as this Python loop does (scope `write:plugins`, with `group_ids` holding `rbac_group_` IDs):

```python
client = anthropic.Anthropic()

for group_id in group_ids:
    client.organization.plugins.installation_settings.update(
        group_id,
        plugin_id="plugin_01Hq3vX8kZcN2mB7pR4tY9wL",
        installation_preference="available",
    )
```

That `503` carries the header `x-should-retry: true`, and the write is safe to repeat. Wait a second or two, then send it again.